If a multiple-choice item lists both `1/2` and `50%`, or `0.5` and `2/4`, it has two correct answers, because these forms are all one answer. Offering both `a × b` and `b × a` causes the same trouble: they equal the same number, and each can be defended unless the question states which factor is the group count. Both warnings come from Anthropic's k12-check-for-understanding skill (GitHub repository anthropics/k12-teacher-skills), which calls factor order "a convention, not a fact."